**Highest p99/p50 variance as the operational risk**

Which part of a legacy system counts as its operational risk? In a code-modernization plugin assessment, the answer is the domain whose p99 runtime varies most from its p50 runtime, that is, the one whose slowest runs stray furthest from its typical run. Claude can only make this call when telemetry such as batch logs, runtime exports or an APM MCP server supplies the percentiles. The rule of flagging the highest-variance domain comes from the plugin's modernize-assess command.